**Q: Surely the biggest model always wins a quality-versus-cost comparison? I assumed Opus was the only safe pick for an agent.**

That depends on your eval. In the insurance-style claims-adjudication eval of the Claude Cookbook's "Cost Optimization on the Claude API" notebook (August 9, 2026), the Pareto-optimal setup from the model-and-effort sweep was Sonnet at medium effort with prompt caching, labeled "sonnet · medium · cached". Pareto-optimal means nothing cheaper scored as well.

It passed 10/10 claims in both trials at about $500 per 10k tasks ($500 and $494). The notebook's cached Opus runs also scored 10/10 but cost $1,205 to $1,512, and its low-effort Sonnet runs slipped to 9/10 and 8/10. These results describe that notebook's models and its ten-claim task only.